**Q: I want a little "here's what I'm considering" area in my tutoring app that fills in live, with the real answer underneath. Does the Claude API support anything like that?**

Yes, by streaming thinking summaries. With thinking, Claude reasons through a problem before it answers. Your application can display a summary of that thinking as it arrives and then show the answer. For your layout, the summary fills the upper area first and the answer follows below. What you show there is a summary of Claude's thinking, so label it that way. If the app also uses tools, don't expect thinking on every request: Claude determines the need again each time, and a request that only processes tool results can skip it.